To continue past the first page of a Claude Enterprise organization's effective spend limits, a client copies a cursor from one response into the next request. Every response from the Claude API's beta List Effective Spend Limits endpoint (`GET /v1/organizations/spend_limits/effective`, not supported for Claude Console organizations) includes `next_page`, whose value is a string or null. The string is opaque, so the client passes it along as received, in the optional `page` query parameter.